`content` in a seeded `user.message` is a list of content blocks. In the Python SDK, the event goes into the `initial_events` argument of `client.beta.sessions.create()`, next to the ID of a pre-created agent and the ID of an environment, to give a Claude Managed Agents session its first user message:

```python
session = client.beta.sessions.create(
    agent=AGENT_ID,
    environment_id=ENVIRONMENT_ID,
    initial_events=[
        {"type": "user.message", "content": [{"type": "text", "text": "Review the auth module."}]},
    ],
)
```

The text sits in a block with `"type": "text"`, and the session is created in `running`.